A ferry operator's timetable agent calls the company's own tide-lookup tool, then reaches its spending cap before the answer comes back. The developer's code returns the tide data, receives no error and waits for a revised timetable that never arrives.

On Claude Managed Agents (beta), a session at its budget still accepts events that settle work in progress, including `user.custom_tool_result` and `user.tool_result`. Acceptance is not a restart. The platform records the result, makes no new model request, and leaves the session paused at its budget.

Sending the result a second time is unnecessary, since it has already been recorded. What the session needs is an update that either sets `max_list_cost` strictly above the consumed list cost (spend at public list rates) or removes the budget, a one-way step. An accepted update resumes the budget-paused work automatically.